# Incident write-up: a closed `bash` call that ran anyway

**Setup.** A team ran a Claude Managed Agents session (beta, header `managed-agents-2026-04-01`) with async tools, where the agent starts scripts and each script reaches files and the network only through tool calls. The session used a self-hosted sandbox, in which the team's own worker ran the calls.

**What happened.** The turn stopped at the tool use limit while a cleanup script was working. The engineer on duty expected the script to halt, but the thread kept the `running` status and accrued runtime, so she interrupted the agent. An `agent.tool_result` event with `is_error` set to `true` appeared for the script's open `bash` call. Later the worker claimed the session again and ran that command.

**Findings.**

1. Scripts survive most stops and go on with no time limit. An interrupt is the way to end them. At the budget, the server ends some scripts on its own.
2. The interrupt worked as designed. When the server ends a script, it closes every open call of that script, including calls that wait on the client. Other triggers include the agent ending the script, a script that can't be resumed, the thread's memory limit, a rule at the budget cap, an error that ends scripts, and a non-budget stop that fails a workflow run's thread.
3. The error result was the close itself. Built-in tools get `agent.tool_result`, MCP tools get `agent.mcp_tool_result`, and custom tools get `user.custom_tool_result`.
4. In a self-hosted sandbox, a worker can still execute a call after the server has closed it, for example on its next claim of the session.

**Action.** The team no longer treats a closed call as a guarantee that an action in the sandbox was prevented.